# Migration checklist: from a one-host trial to cloud file storage on self-hosted Claude Managed Agents

A team tried a self-hosted Claude Managed Agents server on one host, with `store.backend: memory` and file contents in a local folder. It now plans `store.backend: postgres` and a cloud file store. This checklist covers the file and scheduling settings that the move touches.

1. **Change the file backend.** The trial set `files.store.backend` (`CMA_FILES__STORE__BACKEND`) to `directory`, which is for servers on one host. The other three values, `azure`, `gcs`, and `s3`, work only with `store.backend: postgres`. Replace the value and don't delete it, because the setting has no default and the Files API is off without it.

2. **Swap the backend's own settings.** `files.store.directory.path`, the path of an existing directory, applies only to `directory`.

   | New backend | Settings to fill in |
   | --- | --- |
   | `azure` | `files.store.azure.account` (storage account) and `files.store.azure.container` |
   | `gcs` | `files.store.gcs.bucket` |
   | `s3` | `files.store.s3.bucket` and `files.store.s3.region` |

   Of these five, only the S3 Region has a default, which is the value of `AWS_REGION`. A server without `AWS_REGION` requires `files.store.s3.region`.

3. **Stop relying on the session cap.** `limits.max_active_sessions` (`CMA_LIMITS__MAX_ACTIVE_SESSIONS`) bounds the sessions running a turn at once, `64` by default and unlimited at `0`, but only with `memory`. With `postgres`, `scheduler.max_concurrent_turns` bounds the turns that each server runs at once.

4. **Review the polling interval.** `scheduler.claim_poll_interval` (`CMA_SCHEDULER__CLAIM_POLL_INTERVAL`) applies only with `postgres`. It sets how often a server with a free turn slot checks the database for waiting work. The default is `1s`, and the lowest allowed value is `50ms`.

5. **Restart and verify.** Edits to the settings file need a restart, followed by a check that the servers started.